Claude voice mode was singled out by Mark Mollenkopf, Director of Software Engineering at Mid-Ohio Food Collective, in Anthropic's case study of the food bank. "One of the game-changing uses of Claude for me and members of my team has been using Claude in voice mode to have a two-way conversation on a particular topic," he said. Mollenkopf uses it to work through infrastructure, architecture and pipeline options, and the team's business analysts use it to turn what they see in the field into prototypes.